**Is base64 the only way to get an image into a Claude Messages API call?**

*I've always encoded pictures myself and assumed there was no other choice.*

Base64 is one of three options. An image content block in the Messages API has a `source` object, and that object's type can be any of these:

* `base64`: the encoded image travels inside the request.
* `url`: the request points to the image's web address.
* `file`: the request refers to an image that you uploaded through the Files API.

Choose by where the picture lives. If it's already at a URL, `url` lets you skip the encoding step. If you've put it in the Files API, `file` is the matching type. For bytes that your code is holding, `base64` still works.